The **Connect storage** dialog box has a step named Create in AWS, and that step provides the only setup file a customer should run for an Amazon S3 customer-held bucket under Enterprise Frontier Safeguards (EFS). Its commands arrive with two values already in place: the organization ID of the platform and the user profile ID of the customer.